A collector that expects an authentication header, for example `authorization`, needs that header on every delivery from an Anthropic OpenTelemetry destination. Once registered, the values never come back from the API, and reading the destination reveals just the names, through the `header_names` attribute. In the Anthropic Terraform provider, these request headers are supplied as a sensitive, write-only map of strings in the `headers_wo` argument of `anthropic_beta_telemetry_destination`.